**Cross-conversation notes without a model restriction**

Choosing a Claude model does not limit whether an agent can keep notes between conversations, because the feature for it works on every model through the Messages API. Those notes sit in storage that the developer runs, which puts their retention in the developer's hands. Two data-handling statuses apply to `/v1/messages` requests that use it: HIPAA eligibility, and zero data retention eligibility with restrictions for Covered Models. The feature is the memory tool, named `memory` in requests, and its status is stable on the Claude API, Amazon Bedrock, Claude Platform on AWS, Claude Models on Google Cloud and Microsoft Foundry.